Claude Marketplace is a Claude Platform offering through which a customer can pay for Claude-powered solutions from Anthropic's partners using the commitment it already has with Anthropic. Anthropic lists it among the ways to extend and customize what Claude can do, next to the Model Context Protocol (MCP), Skills and memory stores.